"Self-hosted sandbox" is the name Claude Managed Agents (beta) gives to an environment (a reusable template that sessions reference) created with `config: {type: "self_hosted"}`. It is the option for running tool execution in your own infrastructure instead of Anthropic's. The name covers the sandbox only. The agent loop continues to run on Anthropic's side, so the agent as a whole does not move to your systems.